A legal operations manager has heard that other practitioners publish their own add-ons for legal work. He would like to find a useful one, but he does not want to install something unchecked on his team's setup.

The `legal-builder-hub` plugin in Anthropic's Claude for Legal provides community skill discovery and install with a trust gate. A skill is a unit of a plugin that runs as a slash command. Three agents cover the steps:

```
/legal-builder-hub:registry-browser
/legal-builder-hub:skill-installer
/legal-builder-hub:skills-qa
```

Skill Registry Browser searches watched registries for community legal skills. Skill Installer installs a community skill with trust checks and skills-QA. Skill QA evaluates a skill against the Legal Skill Design Framework. He browses first, and installation through Skill Installer includes the checks.